**What do I search for in my tracing tool to find Claude API spans, and how long until the Console reflects delivery?**

Filter on `service.name` = `claude-platform`. You need traffic first, in a workspace that your OpenTelemetry destination (the OTLP endpoint that you registered) covers: send a Messages API request from playground or from your application, or start a Managed Agents session.

Next, look at the **Delivery** column on the Claude Console's OpenTelemetry settings page. It should show **Healthy** for the destination, which can take about a minute. When it shows **Failing** instead, hover over the status to read the last error.